A technical lead is scoping a Linux app for a webinar startup. Her wish list includes chat, recording, live streaming, captions and a whiteboard, and she wants to know where each feature is reached.

In the Zoom Video SDK for Linux, each feature has a helper object obtained from the `IZoomVideoSDK` singleton. The Zoom plugin's video-sdk skill, in Anthropic's knowledge-work-plugins repository, lists the getters: `getAudioHelper`, `getVideoHelper`, `getShareHelper`, `getChatHelper`, `getRecordingHelper`, `getLiveStreamHelper`, `getLiveTranscriptionHelper`, `getCmdChannel`, `getPhoneHelper`, `getCRCHelper`, `getWhiteboardHelper` and `getSubSessionHelper`. One breaks the naming pattern: `getCmdChannel` returns an `IZoomVideoSDKCmdChannel`, with no "Helper" in either name.

```cpp
IZoomVideoSDKChatHelper* chat = video_sdk_obj->getChatHelper();
IZoomVideoSDKRecordingHelper* rec = video_sdk_obj->getRecordingHelper();
IZoomVideoSDKLiveStreamHelper* stream = video_sdk_obj->getLiveStreamHelper();
```

Her remaining items map to `getLiveTranscriptionHelper` and `getWhiteboardHelper`.